**My agent's entire job is filing tickets in our tracker. That has a clear finish line, so it's an outcome in Claude Managed Agents, right?**

No, start it with `user.message`. A Managed Agents session or scheduled run whose work is changing records in outside systems, such as filing, escalating or closing tickets, does not kick off with an outcome. Outcomes, set through `user.define_outcome`, are for work that yields an artifact like a report, a dataset or a PR, which a grader scores against your rubric. The answer changes if your agent later does both, for example filing tickets and producing a dataset of them. In that case the artifact decides, and the session keeps an outcome.